The Okafor family's annual review is tomorrow at nine, and their advisor, Helen, has nothing on paper yet. She wants one document that reminds her where things stand and what to raise.

The `/pre-meeting` skill in Anthropic's Claude for Financial Advisors plugin builds that client review prep document. It has seven parts: a snapshot, relationship signals, open items, a portfolio review, planning topics, an agenda and talking points.

Helen runs `/pre-meeting` in Claude Cowork. Claude pulls what it needs from whichever of her third-party connectors are live, and she can paste or upload material from any system that isn't connected. The document gathers and organizes information for her. Deciding what to recommend to the Okafors remains her job as the advisor.